An office manager, Lucia, replies to an email thread through an assistant connected to a Model Context Protocol (MCP) server. A form appears with two recipients already filled in, but she wants only Alice to get this reply and wonders whether she is stuck with both.

She can edit the field. The form is an MCP elicitation, a tool's on-demand request for information, and the addresses are default values that the server supplied:

```typescript
recipients: {
  type: "string",
  title: "Recipients",
  default: "alice@company.com, bob@company.com"
}
```

SEP-1034 (created 2025-07-22, status Final) says that default values are visible to users, who can modify them before submission. Lucia deletes Bob's address and then submits. A client that doesn't support defaults MAY ignore them entirely, in which case she would type the address herself. SEP-1034 records the accepted design, with the current MCP specification holding the authoritative requirements.